How much fits into one Claude call on Amazon Bedrock (`bedrock-runtime`)? Two numbers answer that. A request heavy with images or carrying big documents might run out of room at 20 MB, Bedrock's request payload limit, while tokens are still to spare. The token ceiling is the context window: Claude Haiku 4.5, Claude Sonnet 4.5, Claude Opus 4.1 and Claude Opus 4.5 allow 200k tokens, and models from Claude 4.6 onward allow 1M tokens.